After a proxy change at a retail chain, a finance manager reports an odd failure. Claude still answers inside Excel and inside PowerPoint, but the part that lets it work between the two programs has stopped. The company signs in with Claude accounts and limits Claude access to approved network addresses.

The stopped feature is work across apps in the Claude for M365 add-in, which uses the WebSocket bridge at `bridge.claudeusercontent.com`. With IP allowlisting enabled for Claude, Anthropic checks connections to that domain against the organization's Claude IP allowlist, using the address they arrive from. If the proxy sends traffic for that domain out through an address that is not on the allowlist, work across apps stops while the rest of the add-in keeps working. The IT team should check which egress address the proxy now uses for that domain.